**Decision Guide: Picking a Review Skill in HireOtto Marketing Skills**

HireOtto states that its Claude plugin, HireOtto Marketing Skills, lets users review five things with live authorized data: campaign performance, budget pacing, account health, organic rankings and conversion tracking. That data comes through HireOtto's hosted MCP (Model Context Protocol) connectors. The questions below match common review needs to four of the plugin's skills.

**Did Google Ads delivery stop or spend shift recently?** Choose `google-ads-daily-ops`. Intended for daily or short-period operational reviews, it checks for interruptions in delivery, changes in spend, serving diagnostics and the pacing of shared budgets.

**What is worth improving in Google Ads?** Choose `google-ads-weekly-optimization`. Its review takes in mature performance, search terms, opportunities in keywords and ads, Search visibility and prioritized optimization candidates.

**How does the website compare with an earlier period?** Choose `ga4-performance-review`. Working with GA4 (Google Analytics 4), it sets website and marketing performance side by side across comparable periods and identifies changes in acquisition and conversion. It investigates the meaningful drivers through native batch reporting.

**Is conversion measurement itself healthy?** Choose `conversion-tracking-validator`. This skill validates measurement health, compares activity and investigates regressions. It draws on whichever relevant GA4, Google Ads and GTM (Google Tag Manager) connections are available, and a single one of those servers or any combination is enough.

The last two skills both deal with conversions, and the question decides between them. A change in conversions between periods belongs to the GA4 review, while a doubt about the measurement belongs to the validator.